**A fallback to an older Claude model fails on its thinking setting**

Imagine retry logic that resends a request to Claude 4.5 or an earlier model while keeping `thinking: {"type": "adaptive"}`. If that older model supports only extended thinking, the Claude API rejects the retry with a 400 `invalid_request_error` reading `adaptive thinking is not supported on this model`. The fallback path has to rewrite the field into the extended thinking form, `thinking: {"type": "enabled", "budget_tokens": N}`, replacing `N` with a token budget before the request goes out.